A merger consequences analysis is what Claude is told to build when a user runs the accretion/dilution command of Anthropic's Investment Banking plugin. To do that work, Claude is directed to load a skill called `merger-model`. The slash command that issues both directions, loading the skill and building the analysis, is `/merger-model`, published in the GitHub repository anthropics/financial-services.